Anthropic's data team wrote in June 2026, in its article on self-service analytics with Claude, that it often sees companies build a significant amount of infrastructure to account for current model shortfalls that become moot once the models improve. In the team's view, the alternative is knowing where models fall short and waiting for model improvements to fill the gap. That route has significantly less overhead, the team says, but it may not fit a company's risk tolerance.